**"Service account no longer exists": what the Console message means**

A developer opens a Linked billing (beta) app in the Claude Console and finds a notice that its service account no longer exists, along with a **Delete app** button. Meanwhile no billing works and `auth.claude.com` rejects all code exchanges. The app can be kept, because assigning a new operator ends the blockage. One case needs Anthropic support: with the default workspace archived too, the Console can't select a replacement. The cause of all this is an archived operator service account, the account that bills linked customers.